# Briefing: parse, retry and log Zoom API errors

Among its error-handling best practices, the REST API common-errors reference in the partner-built Zoom plugin for Claude (Anthropic's knowledge-work-plugins repository) sets out three JavaScript patterns.

**Parsing.** `handleApiResponse(response)` returns parsed JSON on success. If `response.ok` is false, it reads the JSON error body, logs the HTTP status, and, when `error.errors` is an array, logs each entry's `field` and `message`. It finishes with:

```javascript
throw new Error(`${error.code}: ${error.message}`);
```

**Retrying.** `retryWithBackoff` retries only statuses of 500 or above and 429. Other errors, and the error from the last attempt, are rethrown. The delay doubles from `baseDelay` and gains up to 1000 ms of random jitter; `sleep` pauses for the given milliseconds.

```javascript
async function retryWithBackoff(fn, maxRetries = 3, baseDelay = 1000) {
  for (let attempt = 1; attempt <= maxRetries; attempt++) {
    try {
      return await fn();
    } catch (error) {
      const isRetryable = error.status >= 500 || error.status === 429;
      
      if (!isRetryable || attempt === maxRetries) {
        throw error;
      }
      
      const delay = baseDelay * Math.pow(2, attempt - 1);
      const jitter = Math.random() * 1000;  // Add randomness
      
      console.log(`Retry attempt ${attempt} after ${delay + jitter}ms`);
      await sleep(delay + jitter);
    }
  }
}
```

**Logging.** The reference recommends recording errors with context. `logApiError` captures an ISO timestamp, the status, code and message, and the call's endpoint, method and userId. It prints the entry as JSON and leaves a commented-out line for a monitoring service.

```javascript
function logApiError(error, context) {
  const logEntry = {
    timestamp: new Date().toISOString(),
    status: error.status,
    code: error.code,
    message: error.message,
    context: {
      endpoint: context.endpoint,
      method: context.method,
      userId: context.userId
    }
  };
  
  console.error('API Error:', JSON.stringify(logEntry, null, 2));
  
  // Send to monitoring service
  // monitoring.track(logEntry);
}
```